Assigning a TestDino exploratory testing session to a teammate does not require knowing that teammate's user ID. An email address such as alice@example.com is also a valid way to identify the assignee, and a user ID works as well. Either value is passed in the `assigneeUserId` parameter of TestDino's session tools, according to the TestDino plugin's testdino-sessions skill.